**The migration log for our self-hosted Claude Managed Agents upgrade keeps printing the same line about waiting for a lock. What does it mean, and should I kill something?**

Another database transaction is blocking the migration. Either of these messages, when repeated in the migration log, points to that cause, with `{lock}` standing in for the lock involved:

- `a migration still waits for {lock}`
- `the database ended a migration's wait for {lock}`

Let the blocking transaction finish if you can. Ending it discards its uncommitted work, so termination has a cost. If you do have to end it, `pg_terminate_backend` does that. On Kubernetes, run `helm upgrade` again after the migration Job finishes or fails.